**Two conditions that together remove a pair of Claude features**

The first condition is that the request comes from a CMEK organization. The second is that the model belongs to the Claude Fable or Claude Mythos family. When both hold, two features are off the table, even though Vertex AI, Microsoft Foundry, Amazon Bedrock, Claude Platform on AWS and the Claude API all carry them at general availability in other cases. Those features are strict tool use and structured outputs.